**Create, get, delete: exercising Zoom meeting calls in order**

Creating a meeting, retrieving one and deleting one are the three operations used to demonstrate Zoom API testing in the partner-built Zoom plugin for Claude, published in Anthropic's knowledge-work-plugins repository. The first test creates a meeting with the topic 'Test', and the second and third take a `meetingId`.

```javascript
await testAPICall('Create meeting', () => 
  createMeeting({ topic: 'Test' })
);
await testAPICall('Get meeting', () => 
  getMeeting(meetingId)
);
await testAPICall('Delete meeting', () => 
  deleteMeeting(meetingId)
);
```

Every step is awaited before the next one starts. The wrapper that logs "Pass" or "Fail" for each step is the testing guide's `testAPICall` helper.